**Which question does the Claude API ask first about replayed thinking?**

Two things can be wrong with earlier reasoning that a client sends back to the Claude API: the current model may not read the producer's reasoning, or the conversation leading up to it may have been edited. The API takes readability first. It begins by determining whether the model now handling the request reads `thinking` blocks from the model that wrote them, and it turns to changes in the preceding conversation only afterwards. The first step is named the model check and the second is named the prefix check.